`tool_search` is the single tool that Claude receives at the start in the Claude Cookbook recipe "Tool search with embeddings", published November 24, 2025, with Python code that uses `claude-sonnet-5-5`. It is a meta-tool for discovering other tools. The rest of the recipe's library, including tools such as `get_weather`, `convert_currency` and `get_stock_price`, is not provided initially and has to be found by searching through `tool_search`.